A conference-scheduling copilot maintains a config file of allowed models for each deployment target. Organizers chat with it for weeks, so a model qualifies only if old planning talk can be summarized while recent decisions stay verbatim. The developer is adding entries for Claude Models on Google Cloud (Google managed) and Microsoft Foundry (hosted on Anthropic).

One entry serves both, because they share a model list for keep-tail compaction (beta, `compact-2026-09-04`). It equals the Claude API's list minus Claude Mythos Preview, leaving 17 models: Claude Fable 5.2, 5.1 and 5; Claude Mythos 5.2, 5.1 and 5; Claude Opus 5.6, 5.5, 5, 4.8, 4.7 and 4.6; Claude Sonnet 5.6, 5.5, 5 and 4.6; and Claude Haiku 5.5. Microsoft Foundry (hosted on Azure) needs a separate entry, since its list holds just seven models.